**Order of `system` and `prompt` in the cached prefix**

`system` comes before `prompt` in the prefix of a Claude Code mod's `$.model.complete` request, the prefix being the start of the request that the Claude API caches up to a breakpoint. Two consequences follow. A cache breakpoint set in `prompt` covers `system` as well. A call that passes a different `system` misses the cache, even if its `prompt` begins with the same static block.

```javascript
// RULES is your own string; arrays need Claude Code v2.1.292 or later
await $.model.complete({
  model: 'haiku',
  system: 'Reply with one word: bug, feature, or question.',
  prompt: [{ text: RULES, cache: true }, { text: e.args }],
})
```